# Questions and Answers on the claude-code-action Code of Conduct

**Where does the text come from?**
The CODE_OF_CONDUCT.md file in Anthropic's GitHub repository anthropics/claude-code-action is an adaptation of the Contributor Covenant, version 2.0, available at https://www.contributor-covenant.org/version/2/0/code_of_conduct.html. Mozilla's code of conduct enforcement ladder inspired its Community Impact Guidelines.

**What are the Community Impact Guidelines?**
They are the guidelines community leaders follow in determining consequences for any action they deem a violation. Four levels are listed in order: Correction, Warning, Temporary Ban and Permanent Ban.

**Who makes the pledge, and what do they commit to?**
Members, contributors and leaders make it together. They commit to making participation harassment-free for everyone, and to acting and interacting in ways that contribute to "an open, welcoming, diverse, inclusive, and healthy community."

**Which characteristics does the pledge name?**
It holds regardless of race, religion, ethnicity or nationality; age, body size, personal appearance, or visible or invisible disability; sex characteristics, gender identity and expression, or sexual identity and orientation; and level of experience, education or socio-economic status.

**Does the code apply only inside community spaces?**
No. All community spaces are covered, and so are public spaces when an individual is officially representing the community. Three examples of such representation are given: using an official e-mail address, posting via an official social media account, and serving as an appointed representative at an event, whether online or offline.